A concert-listings agent on `claude-fable-5-2` appends a paused response to its history and posts the history back as is. The last item in `messages` is a server tool result, and the API answers with a 400 carrying `resumption_token_required`.

With Resumable Messages enabled (beta, header `resumption-2026-10-08`), certain requests can't go out without a resumption token. They are requests whose `messages` ends in one of these:

- a server tool call
- a server tool result
- an incomplete `thinking` block

The same holds on a message thread for a continue request from a paused response when `messages` is empty.

The agent fixes the error by sending the token. If it has none, it continues without one: it retries an earlier resuming request before that token expires, starts the turn again, or prepares the turn and asks Claude to continue.